**Q: How do I see who is holding a Claude Code self-hosted runner? Some of ours only log `locked_account=yes` with no name.**

Look at the runner's `claude_code_self_hosted_runner_locked_account` metric or the `locked_account` field of its `[runner:health]` log line. Both show the owner's email, but only after the runner has been issued a session token that carries an `act.email` claim.

Sessions of a Claude Tag agent never carry that claim. Without it, the runner emits no `locked_account` series and logs `locked_account=yes`. That value tells you the runner is locked to an owner but not which one. The check is useful when sessions stay queued in a self-hosted environment (public beta on Team and Enterprise plans), since every online runner may be locked to a different owner.